**A Messages API call to Claude Mythos 5 on Amazon Bedrock came back with HTTP 200 and an empty `content` array. Is that a known thing on this platform?**

Look at `stop_reason`. If it is `refusal`, a safety classifier, which is a check that runs on requests and responses, declined the request. Classifier refusals are available through the Messages API on Amazon Bedrock, and Claude Mythos 5 is one of the eight models covered:

- Claude Fable 5.1
- Claude Mythos 5.1
- Claude Fable 5
- Claude Mythos 5
- Claude Opus 5.5
- Claude Opus 5
- Claude Sonnet 5.5
- Claude Haiku 5.5

Because the status is 200, error handlers and automatic retries don't catch a refusal. Amazon Bedrock (bedrock-runtime) is a separate platform entry with a different list of models.